**Why matching hooks run side by side**

Suppose a logging command and a safety check are both configured to run before Claude executes a Bash command in Claude Code. They do not form a queue in which the first must finish before the second begins. Claude Code launches every matching hook in parallel. The trigger for that launch is called a hook event: a fixed point in the lifecycle at which Claude Code fires the user-defined hooks registered for it. In this case the event is `PreToolUse`.